**Someone told me each Claude apps gateway replica only forwards 256 requests at a time. True?**

That's correct. A single replica of the Claude apps gateway sends no more than 256 requests upstream at once. Claude Code 2.1.274 made the limit visible in two places. The gateway writes a log line at startup that shows the limit, and it issues a warning whenever a replica has more requests open than the 256 it can send upstream at the same time. The figure applies to each replica, so the warning tells you that one particular replica is holding more open requests than it is forwarding.